Omar has a terminal open, an API key in the environment variable `ANTHROPIC_API_KEY`, and a request from his manager to start recording activity in their Claude organization today. He does not want to write a program for a one-time change.

One curl command against the Claude API's beta Update Compliance Settings endpoint enables the Compliance API and begins capturing organization activity events:

```bash
curl https://api.anthropic.com/v1/organizations/compliance_settings \
    -H 'Content-Type: application/json' \
    -H 'anthropic-version: 2026-10-21' \
    -H "Authorization: Bearer $ANTHROPIC_API_KEY" \
    -d '{
          "state": {
            "type": "enabled"
          }
        }'
```

The endpoint's method is `POST`, and the key travels as a bearer token in the `Authorization` header. On success Omar gets HTTP 200 with `state` shown as `{"type": "enabled"}`. If the Compliance API was already on, the request still succeeds and changes nothing.